A terminal request meant for Claude Models on Google Cloud (Anthropic managed) can end up at the Claude API, sent with some other credential configured on the machine. It can also stop with an authentication error. Both outcomes occur when the tool disregards `ANTHROPIC_GOOGLE_CLOUD_PROJECT` and `ANTHROPIC_GOOGLE_CLOUD_WORKSPACE_ID`, as `ant` CLI versions without support for this offering do with the `ANTHROPIC_GOOGLE_CLOUD_*` variables. If you use the `ant` CLI in place of an SDK, install or update to its latest version.